**Eraser in the Claude marketplace: a briefing**

Eraser has a listing in the Claude marketplace at claude.com/marketplace/plugins/eraser. Its tagline reads "Generate, manage, and update Eraser diagrams and files." The listing lets a user generate, create, read and update diagrams, documents and files in their Eraser workspace directly from Claude.

**What the listing says it is for**

Three kinds of work appear in the listing's description. A user can describe a system in natural language and have their agent generate a complete diagram. They can create rich technical docs, starting from code or from conversations. They can also manage files across the Eraser workspace.

**Where the work ends up**

According to the listing, every change is saved to the user's Eraser account, and the user can reach it from the Eraser app. A diagram generated during a conversation with Claude is therefore stored in Eraser and can be opened there afterward.

**How Claude acts on the workspace**

A tool is a named action that Claude can call on a connected service. The Eraser listing names ten of them: `get`, `list`, `search`, `generate`, `generateEdit`, `create`, `update`, `delete`, `export` and `selectTeam`.